**Mixed cache lifetimes in a single Claude API request: does the order of the blocks matter?**

Yes. Entries with the longer TTL (time to live) have to appear before entries with the shorter one, so a 1-hour entry must precede every 5-minute entry. You also need explicit block-level `cache_control` markers to give blocks their own TTLs, because automatic caching places only one breakpoint. This ordering is valid:

```json
"system": [
  {"type": "text", "text": "<stable instructions>", "cache_control": {"type": "ephemeral", "ttl": "1h"}},
  {"type": "text", "text": "<session context>", "cache_control": {"type": "ephemeral"}}
]
```

The second marker has no `ttl`, so it gets the 5-minute default. Moving `"ttl": "1h"` from the first block to the second would break the ordering rule.